After a cleanup of old services, a brewery's production-planning agent stops finishing its morning run. It reaches the step that reads fermentation tank levels and goes quiet. The developer realizes that the code which answered those lookups was removed along with the rest, though the agent still has the tool and still calls it.

With Claude Managed Agents (beta) on a self-hosted sandbox, a custom tool needs a worker or a client that serves it. When neither does, the agent's call never returns, and the session sits `idle` with the stop reason `requires_action`. Seeing that status and stop reason narrows the search. The brewery's fix is to serve the tank-level tool again from a worker or a client. The identical state also appears when a call needs your tool confirmation, so the developer should rule that out as well.